**I'm returning to a repo I haven't touched for a while. Does the Cowork Memory plugin really have a skill for getting oriented in a codebase?**

It does. The `smart-explore` skill in the Cowork Memory plugin explores a project or codebase using memory as a guide. According to the plugin's listing in the Claude marketplace, it is meant for requests such as "explore this project", "understand the codebase", "give me an overview" or "catch me up on this project". The last of those phrases fits your situation. The memory guiding the exploration is the persistent context that Cowork Memory keeps across Cowork sessions.